The **Microsoft Entra** tile in the Claude Console's **Connect workload** wizard creates a federation issuer (the record for an Entra tenant in Workload Identity Federation) with `max_jwt_lifetime_seconds` at `7500`. No field in the wizard changes that number during creation. Azure managed identity workloads need `86400`, so complete the wizard first and edit the issuer afterward. The edit can be made on the **Issuers** tab of the Workload identity page (`platform.claude.com/keys/workload-identity`) or through the Admin API.